When someone in a Claude Enterprise organization is in two or more groups that each have a pooled budget (a shared monthly amount, in beta), size decides who pays unless an admin intervenes: the biggest pool goes first, and once it is used up the next biggest with usage left takes over. An admin can instead rank the groups with arrows, most specific team at the top, so that the highest-ranked pool with money left pays. This is "Custom order" in the Pooled budget priority card under Organization settings > Usage, confirmed with "Save order."